**Q: What extras come with paying for Claude?**

Claude paid plans offer enhanced features, including more usage and priority access during high-traffic periods. More usage matters if you chat with Claude a lot, and priority access matters when many people are using Claude at the same time. These benefits belong to the chat experience, where subscribers reach Claude on the web, desktop, and mobile. The Claude API, which developers use to build applications and integrations on Claude models, is billed separately from the subscription, although Claude Max, Ultra, and Team plans include monthly credits for it.